# Removing the web tools from Claude Desktop on 3P

Claude Desktop on third-party (3P) ships two built-in tools for reaching the web. Web Search runs a search-engine query and returns ranked results, and Web Fetch retrieves the contents of a given URL. An administrator removes both by setting the configuration key `disabledBuiltinTools` to this list:

```json
["WebSearch", "WebFetch"]
```

One exception applies. While the organization routes Web Fetch through its own MCP server, the `"WebFetch"` entry does not remove Web Fetch.

Web Search alone can be removed without writing the list. The **Capabilities** page of the Enterprise Admin Console has a **Web search** switch, and so does the **Capabilities** page of the in-app configuration window in Claude Desktop 20.10192.0 or later. Turning the switch off adds `WebSearch` to `disabledBuiltinTools`.

## What the agent can still do

The agent's shell is governed separately, by the egress allowlist `allowedEgressHosts`. With the web tools removed and that list empty, commands in the sandboxed shell reach no host, apart from the hosts that a plugin declares for its command-line tool. The limit depends on the sandbox. In Code sessions where Claude Code's sandbox doesn't run, shell commands can reach any host that the network allows. The agent also keeps its local abilities: it reads and writes local files, runs code against them, and calls any MCP servers that the administrator has provisioned.

## Why a user's setting is no substitute

A user can set either web tool to **Blocked** for their own sessions. That choice is a preference, and the user can reverse it at any time. It removes only the one tool, so shell commands and browser tools still reach whatever the configuration allows. A restriction that must hold for everyone belongs in `disabledBuiltinTools`.